The generation budget in the canva-creator skill, part of Anthropic's small-business plugin, is an estimate of a campaign's Canva volume shown to the owner before Stage 1 begins. The default is 3 candidate designs per Canva-bound calendar row, and each design costs about 5 API calls for autofill, export and polling. The skill gives Canva's limit as 100 requests per minute. Its sample estimate reads:

```
Generation budget for this campaign:
  Canva (social) rows: 8
  Candidates per row:  3   (default — say "single candidate" to use 1)
  Total designs:       24
  API calls (approx):  ~120  (autofill + export + polling)
```